True/False and multiple-choice questions are both permitted when testing an MCP server with an LLM. A complex idea may be posed as True/False in a way that requires evidence, and a multiple-choice format may be used where the LLM has to search different hypotheses. Either form serves a firm rule that surface-level knowledge should not be enough and deep understanding must be required. The rule and both formats come from Anthropic's MCP Server Evaluation Guide, part of the mcp-builder skill in the anthropics/skills repository.